Support chats at a bicycle retailer are dying with 400 errors on Claude Fable 5.2 because the backend trims old messages. The proper repair is a week away, and customers need answers today.

The setting `thinking.block_binding.prefix_mismatch_behavior` controls what happens when a request fails the prefix check, which catches thinking blocks sent back after `system`, `tools` or earlier messages changed. Its default, `"error"`, rejects the request. Setting it to `"drop_block"` drops the affected blocks and lets the request continue without that reasoning. This value requires a beta header:

```text
anthropic-beta: thinking-binding-controls-2026-08-01
```

For the retailer, `"drop_block"` is a stopgap while the trimming code gets fixed. It doesn't suit long-term use, because dropping blocks can raise output tokens. Once a mismatch can only mean a bug in the code, production should run with `"error"`.